The chart digest, shown as `<chart-digest>` in the Helm reference for the Claude Enterprise MCP tunnel chart, ties the install to the chart that you verified. When the digest is empty, Helm installs whichever chart the registry serves. For that reason, any script that supplies the value must stop if it is empty.

```text
oci://us-docker.pkg.dev/anthropic-public-registry/charts/tunnel:<chart-version>@<chart-digest>
```